**What are the subcommands for /incident-response in the Engineering plugin?**

The incident-response skill in Anthropic's Engineering plugin calls them modes, and it has three:

```
/incident-response new [description]     # Start a new incident
/incident-response update [status]       # Post a status update
/incident-response postmortem            # Generate postmortem from incident data
```

The `new` mode takes a description and starts a new incident. With `update`, a status is supplied and a status update is posted. The `postmortem` mode is shown without an argument and generates a postmortem from incident data. When no mode is specified, the skill tells Claude to ask what phase the incident is in.